**I kept retrying dictation in Claude Code and now it says `Voice input is failing repeatedly and has been paused`. Did I get locked out, and for how long?**

The pause is brief. Three voice dictation failures within 10 seconds trigger it, and it lasts until 10 seconds have gone by since the first of those failures. Before v2.1.202, only start-up failures counted toward that total.

The message usually means the microphone or audio stack on this host can't capture audio. Typical cases are a headless server, a remote shell without audio passthrough, or a microphone permission that was denied. Check that you have a working input device, fix the underlying cause, and then trigger voice again.